**Q: I have a few hundred Macs and Windows laptops to point at our LLM gateway. Please tell me I don't have to click through Claude Desktop's settings on each one.**

You don't. With Claude Desktop on third-party (3P), you build and test the gateway configuration on a single device, then export it for the whole fleet. When it works, open the configuration window again (**Developer > Configure Third-Party Inference…**) and click **Export**. That produces a `.mobileconfig` file for macOS or a `.reg` file for Windows, which you deploy through your MDM (mobile device management) system. If your gateway requires a TLS client certificate, each device still needs its certificate set up.